The quote-build skill in Claude for Manufacturing compares sources of machine hours whenever two rungs of its hours ladder exist for an operation. Claude computes the variance in code and flags it, with its drivers named, when it exceeds the threshold set in the Plant context. Otherwise the threshold is 15%, printed word for word as "default threshold, not plant-set". Every hour, range and variance is sent to the figures block.